**Exercise with solution: three firewall drafts for Anthropic traffic**

*Setup.* A team runs an encryption key service and a file host behind a firewall that blocks incoming connections by default. Anthropic connects to both from its outbound addresses: key service calls to the first, file downloads from the second. Three engineers propose rules.

```text
Draft A: allow incoming from 160.79.104.0/21
Draft B: allow outgoing to 160.79.104.0/23
Draft C: allow incoming from 160.79.104.0/21 and 153.61.208.0/20
```

*Question.* Which draft admits every listed source for both systems?

*Solution.* Start from the sources. File downloads can come from `160.79.104.0/21` or `153.61.208.0/21`. Encryption key services belong to a group that can come from `160.79.104.0/21` or `153.61.216.0/21`. That group also holds Git hosts, connectors, webhooks, inference hooks, identity federation, OpenTelemetry trace deliveries and Claude Tag's connected services.

Draft A misses the second range for each system, so it can block legitimate requests.

Draft B points the wrong way. `160.79.104.0/23` is an inbound range, one that your network connects to when reaching Claude. It falls inside the outbound `160.79.104.0/21` on purpose, yet a rule for one direction never covers the other.

Draft C is correct, since `153.61.208.0/20` contains both smaller ranges in a single rule.

*Limits.* Anthropic's breakdown by traffic kind isn't exhaustive. For a team on Claude Platform on AWS, Draft C also wouldn't cover OpenTelemetry trace deliveries, which come from other addresses that can change.